**I've been running tracing pipelines for years and want to be precise here. The per-span byte limit on an Anthropic telemetry destination only counts model prompts and replies, and tool calls fall outside it, right?**

Tool data counts too. The limit you mean is `traces.max_content_bytes` on the `anthropic_beta_telemetry_destination` data source of the Anthropic Terraform provider, which sets the most bytes of content that one exported span can contain. For this limit, "content" covers model prompts and responses, and also tool inputs and outputs. When that content runs longer than the limit, the API shortens it to the limit before delivering the span. The value applies when the destination's `traces.content_mode` is `content`.